A user might run variance analysis in the default Claude Cowork session on one occasion and inside a specific finance project on another. In both places the same variance analysis playbook appears, because the task is what brings it up. Conversations within a project get the same behavior as any other conversation, and this consistency applies to skills generally, the folders of files and resources that teach Claude how to do one kind of work.